Risk detection in self-hosted Claude Managed Agents, where Claude reviews agent sessions for risky behavior, is a good fit in three situations. One is when agents work with code, credentials, or internal systems, since it can show misuse of that access and nobody has to read every session history. Another is when you want to know how to fix a risk. The third is when you want to stop an agent that keeps taking risky actions.